Two kinds of sign-in stay separate when Claude Desktop runs against an organization's inference provider under the Enterprise Admin Console. Anthropic doesn't hold the tokens that result from users signing in to the provider, and the provider never receives Claude credentials or tokens from the app. The credentials on the Claude side belong to the Claude account that each user is provisioned, which exists only for signing in and receiving settings.